**Q: Subagent limits in Claude Managed Agents? Can subagents spawn their own, and do idle ones count?**

Delegation in multiagent orchestration (beta) goes one level deep, so a subagent can't delegate to a further layer of subagents.

Each subagent works in its own session thread, and a session can hold at most 25 child threads at a time. Idle threads count toward that number, so a subagent that has stopped working but whose thread is idle still takes up a slot.

Two kinds of thread are outside the limit of 25: advisor threads, used when the primary thread consults an advisor model, and the threads of a workflow run, the background execution of a program that the agent writes to run many agents.